The Compliance API for the Claude Platform logs organizational audit events but does not log inference activities. Its two categories as of March 30, 2026, admin and system activities and resource activities, together cover user login and logout events, account setting updates, workspace changes, and other organizational audit events. Inference activities, such as user interactions with the model or model activities, fall outside what it records.